# Support thread: "The chat window sits empty, then sometimes gives up"

**Developer's message**

We swapped Claude Sonnet 4.6 for Claude Sonnet 5.6 in a writing assistant that calls the model through LiteLLM. The API hasn't rejected anything. Users used to watch reasoning summaries appear while they waited. Now the panel stays blank for a while, and our client occasionally times out before any text shows up. What did we break?

**Reply**

Probably nothing. A move to Claude Sonnet 5.6 can alter how an application behaves while every API request still succeeds, and your two symptoms both trace back to thinking.

*The blank panel.* A thinking summary is the short account of the model's reasoning that your panel displays. Claude Sonnet 5.6 releases each summary only after it has finished reasoning, so there is no summary to stream while it works. You have two options: indicate progress some other way, or replace the summaries with thinking titles. Titles are in beta.

*The timeouts.* LiteLLM, like any client that waits for text, has to be kept from timing out during the period when Claude Sonnet 5.6 is thinking. Review how long each layer between your users and the API is willing to wait.

While you are in that code, look for other differences that come with no error attached:

- **Effort.** If your requests leave the effort level unset, Claude Sonnet 4.6 ran them at `high` and Claude Sonnet 5.6 runs them at `medium`. Specify `high` if you want the previous level, or compare several levels on your own prompts.
- **Token counts.** Expect different usage numbers for the same requests.
- **Dropped thinking.** The API discards thinking blocks that the receiving model can't read, which matters if you ever switch models in the middle of a conversation.